**New to this: which files do I need on disk for a Claude Code mod?**

You need three, because a mod is a plugin with a manifest, a `hooks.json` and a code file. For a mod named `hello-tabs`, create a `hello-tabs` directory containing `.claude-plugin` and `hooks` directories.

The manifest goes in `hello-tabs/.claude-plugin/plugin.json`:

```json
{
  "name": "hello-tabs",
  "version": "0.1.0",
  "description": "Opens a pane with two tabs and a counter",
  "author": { "name": "Your Name" }
}
```

Next, `hello-tabs/hooks/hooks.json` names the entry point, meaning the file that holds your code:

```json
{
  "modules": ["./register.js"]
}
```

The third file is that code, saved here as the JavaScript file `hello-tabs/hooks/register.js`.